**Q: How can I tell in Claude for M365 traces whether a person hit Stop or the add-in gave up on a model call?**

Check `error.name` on the `agent.stream` span, which records each model API call of the main conversation. On failure it holds the exception class name. `APIUserAbortError` means the user stopped the call. `Aborted` means the add-in abandoned it, which happens in order to retry the call, because the conversation was reset, or because the task pane closed or reloaded. The value `Aborted` alone does not say which of those occurred.

The span reaches the custom OpenTelemetry collector you operate, an option for Claude Enterprise organizations and for direct-provider deployments on Amazon Bedrock, Google Cloud Vertex AI, Microsoft Foundry, or an LLM gateway.